**Code review: an async upload helper using the Anthropic Python SDK**

A teammate submitted this helper, which uploads a file through `AsyncAnthropic`, the SDK's async client:

```python
from pathlib import Path
from anthropic import AsyncAnthropic

client = AsyncAnthropic()


async def upload(path: str) -> None:
    data = Path(path).read_bytes()
    await client.files.upload(file=("file.txt", data, "text/plain"))
```

**Comment 1: the tuple is valid, but a path suits this case better.** File upload parameters accept a `(filename, content, content_type)` tuple, a `BinaryIO` file-like object, or a `PathLike` object such as `pathlib.Path`. The helper reads the file synchronously inside a coroutine. The async client shares the sync client's upload interface, and when it receives a `PathLike` instance it reads the contents asynchronously on its own.

**Comment 2: failures are not examined.** An unreachable API raises `APIConnectionError`, and a timeout raises its subclass `APITimeoutError`; the original exception is in `__cause__`. An error response from the API raises `APIStatusError`, whose `status_code` gives the status and whose `response` attribute is the raw `httpx2.Response` with headers.

Suggested revision:

```python
import anthropic
from pathlib import Path

client = anthropic.AsyncAnthropic()


async def upload(path: str) -> None:
    try:
        await client.files.upload(file=Path(path))
    except anthropic.APIConnectionError as e:
        print(e.__cause__)
        raise
    except anthropic.APIStatusError as e:
        print(e.status_code, e.response)
        raise
```

The first `except` clause covers both connection failures and timeouts, and the second covers error responses. A tuple such as `("file.txt", b"my bytes", "text/plain")` remains a good fit for callers whose content is already in memory as bytes.